**Placing `trustBootstrapDelivery` with a local configuration file**

`trustBootstrapDelivery`, the Claude Desktop key that overrides whether users must approve values from a bootstrap server, belongs next to `bootstrapUrl` in the local configuration file when the rest of the configuration is a local file. Delivering only this key through device management has a side effect: the whole installation becomes managed. The app then ignores the local file entirely, including the `bootstrapUrl` that points at the bootstrap server.